**Permission flags and the `--` separator in a skill's Deno commands**

A tool launched under Deno needs permission flags before it can touch the filesystem or the network, and its own options are kept apart from Deno's by a double dash. Authors of Agent Skills meet both rules when they write a one-off command in `SKILL.md` with `deno run`, the Deno command that executes code from a URL or specifier. In the example, `--allow-read` is a Deno permission, `npm:eslint@9` is the specifier, and `--fix` after `--` belongs to eslint.

```bash
deno run --allow-read npm:eslint@9 -- --fix .
```